# Decision guide: which terms govern model calls from self-hosted Claude Managed Agents

Running the Claude Managed Agents server yourself means that you store each session's transcript, which is its history. Model calls still carry the conversation to the inference provider, the service that answers them. Your choice of provider determines the terms and retention settings for what is sent to the model and what comes back.

| Inference provider | What applies to model calls |
| --- | --- |
| Claude API (the default) | Your organization's data retention agreement and settings with Anthropic. A legacy zero data retention (Legacy ZDR) arrangement, if you have one, covers the calls as it does other Messages API calls. |
| Amazon Bedrock | Your agreement with that cloud provider, data retention terms included. |
| Claude Models on Google Cloud (Google managed) | Your agreement with that cloud provider, data retention terms included. |
| Microsoft Foundry | Anthropic's data use terms, under both Foundry hosting options. Microsoft's terms also govern your use of Foundry. |
| A model gateway | The terms of whichever provider the gateway sends the calls to. |

After choosing a provider, check the model. Some models carry a data retention requirement of their own, and it holds wherever the model is offered, so switching providers doesn't remove it.

Also confirm which deployment you are evaluating. Self-hosted sandboxes are a different arrangement: you host only the sandboxes and Anthropic runs the rest. Whenever Anthropic runs Claude Managed Agents, self-hosted sandboxes included, Anthropic stores the transcripts until you delete them, and Legacy ZDR doesn't cover those transcripts.